Sending reasoning to one place and the answer to another requires seeing the individual events of a Claude Messages API stream. The Python SDK's `stream.text_stream` gives response text, which is enough for simple printing. To tell thinking from text, loop over the object that `client.messages.stream()` opens, keep the `content_block_delta` events, and read the field that matches each delta's type. The loop that provides events is `for event in stream:`.

```python
for event in stream:
    if event.type == "content_block_delta":
        delta = event.delta
        match delta.type:
            case "thinking_delta":
                print(delta.thinking, end="", flush=True)
            case "text_delta":
                print(delta.text, end="", flush=True)
```